The `k12-check-for-understanding` skill, in Anthropic's anthropics/k12-teacher-skills repository, has Claude build an error map before it writes any item. The errors come from those prioritized in `references/learning-commons-kg.md`. The map has three columns: "Error pattern", "Prerequisite gap or on-grade?" and "Stem feature needed", the last being what the question text must contain so a student reasoning that way has the chance to show it. The map is internal working and appears in neither output file.